The webinar "Claude on Google Cloud: Monitoring and Securing Agents at Scale", from Anthropic and Google Cloud, is organized around two questions that it says security and IT teams face. The first is how to enforce what an agent is allowed to do. The second is how to trace and audit what the agent actually did. According to the webinar, these questions arise because autonomous agents can now take actions across systems, make decisions without manual human review, and operate at scale.